**Which MCP Inspector routes work without a token**

A container or orchestrator probe can check MCP Inspector v2 with no credentials by calling `GET /healthz`, whose whole response is:

```json
{"status":"ok"}
```

The web page and its static assets load without authentication too. The gate covers only routes under `/api/*`, on a backend that can start stdio processes. Calls to those routes have to present the per-launch token in the form `x-mcp-remote-auth: Bearer <token>`.